A chief of staff has a leadership meeting coming up and needs one slide on how the company is doing financially. The numbers are spread across several reports in his Box folders.

The Box Agent, Box's AI agent, has a financial summary flow for this, as Anthropic's Box case study describes. The user asks for a slide summarizing the company's financial position. The agent searches the user's Box folders, finds the previous quarterly report and recent monthly updates, and pulls the relevant figures. It returns a formatted draft slide with the initial work done, ready for the team to add insights. If the chief of staff then asks for the same output as a spreadsheet, the follow-up request reuses what the agent already found. Box built this document creation with Anthropic's Skills API.